Config, under Settings in the Claude for Government web portal, sets product behavior for the people an administrator manages. The tenant (the agency's deployment) and each organization inside it have the same page. Each level starts from the one above it, so an organization begins from the tenant's values. The scope bar at the top of Config shows which level is being edited.